**Two conversation rules for adopting Claude Sonnet 5.6**

Conversation history must be sent in full whenever a conversation changes models, a step that applies to every Messages API migration to Claude Sonnet 5.6. Stored conversations have a narrower rule. When the starting model is Claude Sonnet 5, 4.6, 4.5, or 4, or Claude Haiku 4.5, replay each one through the account that produced it. The checklists for Claude Sonnet 5.5 and Claude Haiku 5.5 don't list the account step.